**`anthropic.messages().create` in the Kotlin MCP client**

`anthropic.messages().create` sends the conversation to Claude. In the example Kotlin client for the Model Context Protocol (MCP), which uses protocol version 2025-11-25, it receives a `MessageCreateParams` holding the model, token limit, messages and tools. `MODEL` is `"claude-haiku-5-5"`, `MAX_TOKENS` is `10_000L`, and `tools` holds the MCP server's converted tool definitions. The `messages` list begins with one `MessageParam.Role.USER` entry containing the query. The client repeats the same call, `tools` included, after each round of tool results.

```kotlin
var response = anthropic.messages().create(
    MessageCreateParams.builder()
        .model(MODEL)
        .maxTokens(MAX_TOKENS)
        .messages(messages)
        .tools(tools)
        .build(),
)
```